**Q: I was about to write my own retry loop and timeout handling around the Claude API. Is that already solved somewhere?**

Anthropic's official client SDKs cover both. They come with built-in retry logic and error handling, plus request timeouts and connection management.

They also take on other integration work: type-safe handling of requests and responses, streaming support, and automatic management of the authentication, `anthropic-version` and `content-type` headers. One header stays your responsibility in a specific case: when you authenticate with a Developer API key scoped to the organization, you pass `anthropic-workspace-id`, the ID of the workspace the request runs in, yourself.